Connector coverage in Inference hooks file checks (beta, Claude Enterprise) is partial. The organization's AI security server can allow or deny a file, such as an image, that a member attaches from a connector on claude.ai and that is stored as a file. Files that Claude fetches or sends through a connector aren't checked, or aren't always checked. The same goes for text that syncs from a connected source such as Google Drive.